**Q: I'm new to Claude Desktop. I typed a correction while Claude was in the middle of answering, and it just sat in the chat. How do I make it go through right away?**

Your message was waiting its turn. Claude Desktop v1.52386.0 (2026-09-10) changed how messages sent during a reply behave: they wait in the conversation and look like sent messages. You have two ways to skip the wait. The first waiting message offers Send now, which stops the current reply and sends that message next. Alternatively, press Cmd/Ctrl+Enter when you send, and the message goes out immediately. Both routes cut short what Claude is doing, since Cmd/Ctrl+Enter also interrupts the current turn.